How workspaces and service accounts are arranged, which federation issuers and rules exist, which encryption keys are referenced by identifier, and which endpoint URLs and header names the OpenTelemetry destinations use: all of this can be read in one place. That place is Terraform state, once organization resources are managed with the beta Anthropic Terraform provider. No item on that list is a secret.